**Guarding against runaway generations without clipping normal ones**

An application on the Claude API needs a limit that stops the rare runaway response while letting every valid answer finish. To choose it, find the longest response the task can legitimately produce and add headroom. A tighter value would not produce a more concise answer, because the model cannot see the limit and gets cut off mid-thought. The number goes in `max_tokens`, which should serve as a safety backstop only.